After a teammate installed a plugin, a DevOps lead saw calls hitting an internal deployment tool that nobody remembered approving. The tool had no entry in the managed configuration of Claude Desktop on 3P (third-party), and he had assumed an approval prompt would catch every use.

The likely caller is a mod, which is code that a plugin runs inside Claude Code. Approval prompts, and the safety classifier's review in Auto mode, cover the calls that Claude makes, and Claude Code applies neither to a call from a mod. A mod's call to a tool with no policy entry, or to one set to `"allow"`, can therefore run without the user's approval. To stop a mod's own calls, he sets the tool to `"ask"` or `"blocked"` in the `toolPolicy` of its `managedMcpServers` entry.